**Q: Python MCP tutorial client gives `FileNotFoundError` on one machine and `Connection closed` on another. Same problem?**

They call for different checks. The Python client from the Model Context Protocol (MCP) tutorial launches the server from the command you pass it, as in this example:

```bash
uv run client.py node /path/to/build/index.js
```

For `FileNotFoundError`, ensure that the command itself is available on that machine. That would be `node` in this example, or `uv` for a Python server.

For `Connection closed`, check your server path, then run the server command directly to see whether it starts. Here that means running `node /path/to/build/index.js` on its own, without the client.